Two requests take part in a discounted retry on the Claude Messages API: the one a model refuses and the one sent to a fallback model with the refusal's token. Each of them must opt in to the same beta, so the opt-in belongs on any request that you might later retry as well as on the retry itself. The feature is fallback credit, and the string to send both times is `fallback-credit-2026-07-01`. A shared Python SDK helper that always sets `betas=["fallback-credit-2026-07-01"]` covers both.